A declined request can use up rate limit capacity even when nothing was generated and nothing was charged. On Claude Fable 5.2, which runs safety classifiers, a refusal arriving before any output always counts toward rate limits, while the refusal category decides if it is billed. To recognize one, read the body of the HTTP 200 response: it carries `stop_reason: "refusal"`, and the policy area that fired is named in `stop_details`.